**Q: I keep several `mcp__session_info` entries in `disabledBuiltinTools` so that Claude can't look through people's other conversations. Are all of them still necessary?**

On updated devices, one entry is enough. Claude Desktop v20.3155.1 (2026-12-24) changed `disabledBuiltinTools` for third-party (3P) deployments so that this single entry covers the job:

```
mcp__session_info__conversation_search
```

With it in the list, Claude can't search, list, or read a person's other chats and tasks. One exception remains: a project's main chat can still read that project's threads.

Order matters for the cleanup. Update all devices first, and only then remove your other `mcp__session_info` entries. Keep them in place for as long as any device runs an older version of Claude Desktop.